The uptime monitor for a gardening-advice app stayed green all week, yet several gardeners wrote in about blank answers to their pesticide questions. The developer's error handler only ran when the HTTP status showed a failure, so it never fired.

On the Claude API, a refusal is not an error. When a safety classifier declines a request to a model such as `claude-opus-5-5`, the status is 200 and the message carries `stop_reason: "refusal"`. The app has to look for that value in the parsed body:

```python
if message["stop_reason"] == "refusal":
    show_declined_notice()
```

Other fields make poor signals. `content` is empty for an early refusal but holds partial blocks for a late one. `stop_details.category` and `stop_details.explanation` can both be `null` on a real refusal. `stop_reason` is the field to test.